A weather-data company added a Claude chatbot that shows customers how to call its forecast endpoints. A second Claude call grades the answers on a five-point usefulness scale, and one answer that invented a query option still earned a four.

The scale is the problem. A line such as "rate helpfulness 1-5" is too vague for a Claude judge. A rubric, the list of criteria that the judge reads, should consist of concrete claims that can be checked against the output:

```text
- The response does not fabricate API parameters.
- The response cites at least one source from the context.
```

The first claim targets the invented option directly. The same style of rubric applies whether the judge scores one output alone (pointwise) or chooses between two outputs (pairwise).